`value`, inside the `trigger` of a `compact_20260112` edit, sets the input-token count for server-side compaction (beta) on the tool runner of the `anthropic` Python SDK 1.x. It receives the number that `context_token_threshold` held in the 0.x `compaction_control` argument. The API minimum is 50,000, so an old threshold below that is raised to 50,000. The request also needs the beta name in `betas`.

```python
runner = client.beta.messages.tool_runner(
    ...,
    betas=["compact-2026-01-12"],
    context_management={"edits": [{"type": "compact_20260112", "trigger": {"type": "input_tokens", "value": 100_000}}]},
)
```